"Analyze my sales data" is what Beatriz typed after attaching her dog grooming shop's report. Her real worry was narrower: regular clients seemed to be rebooking less often, and her request never mentioned it.

Claude Academy's AI Fluency for Small Businesses course advises being specific when stating what you are trying to accomplish. Its own comparison fits her case: "understand why repeat bookings dropped last quarter" beats "analyze my sales data." The stronger version names the measure, the change, and the time period.

That goal is the first item in what the course calls a brief, a short note written before opening AI that also records what you already suspect and what a useful output would look like. A clearer brief makes the response easier to evaluate. Beatriz rewrites her goal around repeat bookings and then checks whether the answer addresses the drop.